**`limit` in List Memories (Amazon Bedrock)**

`limit` is an optional query parameter that sets the maximum number of items on each page of List Memories, in the Claude API beta on Amazon Bedrock. It ranges from 1 to 100 and defaults to 20. With `view=full`, which includes each memory's content, a page holds at most 20 items. Both `memory` items and `memory_prefix` items (groups of deeper memories) count toward the limit.

```
GET /anthropic/v1/memory_stores/{memory_store_id}/memories?limit=100
```